**Is there a Haiku or Sonnet option for background tool calls?**

*We route work across Opus, Sonnet and Haiku. Which IDs in those families accept a tool result that arrives later?*

The Messages API feature is called async tools: you answer a call with `status: "running"` and send the outcome when it's ready. Support begins with Claude Opus 4.8 and covers newer models.

- Haiku: `claude-haiku-5-5`
- Sonnet: `claude-sonnet-5`, `claude-sonnet-5-5`, `claude-sonnet-5-6`
- Opus: `claude-opus-4-8`, `claude-opus-5`, `claude-opus-5-5`, `claude-opus-5-6`

Make sure that your router never sends such a conversation to an older model, because a request with the wait tool, a running result or a late result (a later result for the same call) returns a 400 error there.